Adam Hnaien, who co-built the factory-maintenance system ARIA (Adaptive Runtime Intelligence) for the Built with Opus 4.7 hackathon, credited Claude Managed Agents with freeing up his team's week. "Without Claude Managed Agents, we'd have spent the week building infrastructure that Anthropic already hosts: a sandboxed Python environment, secure execution, session persistence, MCP dispatching," he said. By his account, the team instead used those days to build the product around that hosted infrastructure.